After a tense budget meeting, a department head at an architecture practice wants a simple log showing which employee asked for more spending room and which colleague made the call on it. She had been piecing this together from chat messages. The Claude API's `SpendLimitIncreaseRequest` object, returned by the Deny Spend Limit Increase Request endpoint, carries both parties. The `actor` field identifies who submitted the increase request, and `resolved_by` identifies who approved or denied it. In an example response, each looks like this:

```json
{
  "deleted": true,
  "email_address": "email_address",
  "name": "name",
  "type": "user_actor",
  "user_id": "user_01WxYzAbCdEfGhJkMnPqRsTu"
}
```

Her log script must allow for `resolved_by` being `null`, because that field is nullable.